Claude Cowork reached 31,000 Mercado Libre employees, according to a quote in Anthropic's case study on the Latin American e-commerce and financial technology company. The quote reads: "Claude Cowork now reaches 31,000 employees—one of the largest enterprise deployments globally." The ranking among global deployments is the claim of that quote.